Sandboxed commands in a Code session may be unable to read `~/.aws`, `~/.config/gcloud`, or most of `~/.ssh`, where `known_hosts`, `allowed_signers`, and public keys are the exceptions. One trigger is managed tightening: Claude Code managed settings with `sandbox.allowUnsandboxedCommands` at `false`, or with `true` for `sandbox.failIfUnavailable`, `sandbox.network.allowManagedDomainsOnly`, or `sandbox.filesystem.allowManagedReadPathsOnly`. The other trigger is a sandbox switched on by Claude Code's own settings, be they user, repository, or managed. This handling of saved SSH and cloud logins applies from Claude Desktop 18.57950.2 onward.